The Claude Code error `would share its folder with` means two plugin ids map to one folder on disk. When both ids arrive in a single install, such as a plugin and a dependency it needs, you can't fix the error yourself, and no install order helps. A maintainer of the marketplace (plugin catalog) that lists the two plugins has to rename one of them. If they come from different marketplaces, a maintainer of either one can do it.